**My Claude API user profile responses have no `enforcement_status` or `enforcement_actions` at all, and filtering the list by status gives a 400. What's going on?**

Look at the `anthropic-beta` header on the request. The `user-profiles-2026-09-04` beta, and any earlier user profiles beta, leaves out both fields, which report Anthropic's restrictions and bans on a profile. The same betas make the `enforcement_status[]` list filter return a `400`, which accounts for your second symptom.

Remove the user profiles beta from the header. Leave any other betas in place, because only the user profiles one needs to go.